**Will the prompt audit rewrite my whole prompt?**

*Our support prompt contains business rules I can't afford to lose. I'm nervous that `/claude-api prompt-audit` in Claude Code will hand me something unrecognizable.*

You get a patch to review, not a rewrite. The command, part of the Claude API skill that ships with Claude Code, first reports its findings. It then proposes edits as a diff and lists what it left alone on purpose. In a support-desk example, that list held the refund window, the tone requirement, and the quality bar. One hunk from that run:

```text
-After any refund or escalation, verify twice before submitting: re-fetch
-the order, re-check every figure in your reply against the fresh lookup,
-and review the reply a second time for errors.
+Before submitting a refund or an escalation, re-fetch the order and confirm
+every figure in your reply matches the fresh lookup.
```